**Reading a mobile app inventory for a Claude Enterprise organization with CMEK**

An administrator of a Claude Enterprise organization with a customer-managed encryption key (CMEK) lists the Claude app versions on members' phones. The question for each phone is whether chat search sends typed terms in the request URL, because terms in a URL might be recorded in logs outside the organization's key.

Each platform has its own minimum: 1.260916 for Claude for iOS and 1.261123 for Claude for Android. Versions at or above the minimum keep chat search terms out of the URL.

| Phone | App | Installed version | Chat search terms in URL? |
| --- | --- | --- | --- |
| A | Claude for iOS | 1.260916 | No |
| B | Claude for iOS | Earlier than 1.260916 | Yes |
| C | Claude for Android | 1.261123 | No |
| D | Claude for Android | Later than 1.260916 but earlier than 1.261123 | Yes |

Phone D shows why the two numbers can't be swapped: it is past the iOS figure but below the Android one. For phones B and D, the remedy is to update the app.

A "No" in the table describes chat search only. Search boxes that look up items such as projects, artifacts, or members by name also place the typed terms in the request URL, in the apps and on the web, and the version thresholds concern chat search. The search panel in the mobile apps' side menu belongs to that lookup-by-name group, so what a member types there might also be logged outside the key.